**My Zoom Video SDK code is ending up scattered across half my iOS screens. Where is it supposed to live?**

The Zoom plugin, a partner-built Claude plugin in the anthropics/knowledge-work-plugins repository, addresses this in the iOS design guidance of its video-sdk skill: "Use a coordinator/store layer to isolate SDK-specific logic." That layer is the Session Store / Coordinator in the plugin's architecture, a component placed between the SwiftUI or UIKit interface and the Zoom Video SDK for iOS. Following the guidance means moving the SDK-specific code out of the individual screens and into that layer. The screens then talk to the store, while the store calls the SDK and receives its delegate callbacks.